### Have the connection live before the agent gets its task

In the basic Python streaming pattern for Claude Managed Agents with custom tools, the message to the agent is sent while the event connection is already live. Connecting is step one, posting the `user.message` is step two, and handling events, including `agent.custom_tool_use` calls, is step three. The connection in step one comes from the context manager `client.beta.sessions.events.stream`.

```python
with client.beta.sessions.events.stream(session_id=session.id) as stream:  # 1
    client.beta.sessions.events.send(                                      # 2
        session_id=session.id,
        events=[{"type": "user.message", "content": [{"type": "text", "text": "Check order status."}]}],
    )
    for event in stream:                                                   # 3
        print(event.type)
```